A ticket lands in a cloud admin's queue at a board-game publisher: the rules-lookup team should be able to call Claude Sonnet 5 and Claude Haiku 4.5 using their company logins, and no other model.

IAM assumed roles for Claude in Amazon Bedrock (`bedrock-mantle`) cover this. The admin creates an IAM role scoped to those Claude models and writes its two policies.

The trust policy names the identity provider, which can be SAML, OIDC or AWS Identity Center. The permissions policy grants the following action only on the allowed model ARNs, here the ARNs of the two requested models:

```
bedrock-mantle:CreateInference
```

Once the role exists, each developer authenticates through the corporate identity provider and assumes it. AWS STS issues temporary credentials for signing requests, and a session lasts a maximum of 12 hours.